A data engineer looks after two codebases, a billing pipeline and a folder of throwaway scripts. He would like an automated reviewer to scrutinize the first closely and move lightly over the second, and he wants to know how its comments are checked before they reach him.

Code Review, the generally available part of Anthropic's Claude Ship, fits both needs. It performs an in-depth review of a pull request against the codebase through multiple lenses. The process has four steps: it collects findings, adversarially verifies them, categorizes them, and posts them to the pull request. Verification therefore happens before a finding is posted.

Depth is set per repository. Teams choose among three review levels, Quick, Standard, or Deep, so the pipeline repository could be set to Deep and the scripts repository to Quick.